**"External plugin source type is not supported. Supported types: git-subdir, github, url"**

This sync error in a Claude organization plugin marketplace (Team and Enterprise plans) means that an entry in `marketplace.json` points outside the connected repository to a source that organization sync can't fetch. The fix also applies to plugins skipped for unsupported private sources. Move the plugin folders into the marketplace repository, change each entry's source to a relative path such as the one below, then push and re-sync.

```
"./plugins/my-plugin"
```

The alternative is an individual upload: Organization settings > Plugins & skills > "Add" > "Upload a plugin" > "Add to an existing marketplace."